A Zoom co-browsing demo with a customer and an agent can hold several PINs, since backend pre-start records may contain provisional or debug ones. Users should never see those. The interface should display a single clearly labeled value, such as "Support PIN", and the agent should join with exactly that value. According to the zoom-cobrowse-sdk skill in Anthropic's knowledge-work-plugins repository, the one user-facing PIN is the one delivered by the Zoom Cobrowse SDK customer event `pincode_updated`.